"Available integrations" is a table in the practice profile template of Anthropic's privacy-legal plugin (claude-for-legal repository). It tracks three integrations, each with a status and a fallback. Without document storage (Drive / SharePoint), outputs are saved locally and the policy-monitor sweep, which looks for drift between practice and the written policy, runs in direct-query mode only. Without Slack, breach and triage notifications are delivered inline instead of posted. Without scheduled tasks, the policy-monitor sweep runs on demand only. This command re-checks the status:

```
/privacy-legal:cold-start-interview --check-integrations
```